Code review used to be the longest wait on Sunita's team. They fixed it, and now changes pile up waiting for tests and CI instead. She wonders whether the effort went wrong somewhere. Anthropic's article "The path to an AI-native SDLC" warns that after a team fixes one bottleneck, a new one often appears. It cites Anthropic's Deputy CISO, who wrote that, in his experience, test and CI is the most painful bottleneck for engineering teams that make this change.

The article says the earlier work was not wasted, and that each bottleneck is one step closer to an AI-native SDLC, a software development lifecycle with every stage enabled by AI. Its method is to find the stage where work waits longest, fix it with one team, then move to the next, which for Sunita is test and CI.